Claude Opus 5.5 carries instructions through longer conversations without drifting. After it has diagnosed a misconception and drawn a concept map, a visual linking the concept to related ideas, a user can ask for a learning sequence that covers those ideas one at a time, with a workbook exercise for each. The diagnostic context holds throughout. Someone who has just learned base rates might request signal detection theory, information gain and the prosecutor's fallacy in turn.